**Running work that outlives one event in a Claude Code mod**

A once-a-minute check doesn't belong in the body of an event handler. In Claude Code mods, each hook runs for just one event and has a time limit on how long its own code executes. Work that must continue afterwards goes on a timer from the mods API's `$.clock` namespace, such as `$.clock.every` for repeated calls. You start that timer from the mod's `session.start` hook.